A client service associate finds the advisor's prep notes so clear that he considers pasting part of them into an email to the client ahead of the meeting, along with the list of follow-ups.

The end of the pre-meeting template in Anthropic's Claude for Financial Advisors plugin addresses both parts of that idea. The final section of the review prep document is an Action Items table with columns for number, action, owner and due date, and its heading marks it "draft — confirm in meeting". Below it sits this footer:

```
Prepared with Claude for Financial Advisors. For internal use; run client-facing excerpts through /compliance before sharing.
```

The follow-ups are therefore not settled until the meeting confirms them, and any excerpt meant for the client should go through `/compliance` before he shares it.